Questions about an AI system's EU AI Act obligations are meant to be answered through in-conversation analysis marked `[verify]`, with `/ai-governance-legal:aia-generation` as the route to a formal impact assessment where needed. No fixed table mapping role and tier to obligations stands behind the answer, and that omission is intentional. The inventory kept by the ai-governance-legal plugin's `/ai-inventory` skill holds the role, the tier and the basis recorded for each.